**I'm new to this and my MCP server won't be ready for a few weeks. Is there a submission window or deadline for Claude's Connectors Directory that I might miss?**

There's no window to miss. The developer portal at claude.ai/directory/manage is always open for new connector submissions, so you can send in your remote MCP server whenever it's ready. Open the portal, select **Submit new**, and choose **MCP connector**. An account on any paid Claude plan can submit.

Timing can vary after you submit. Anthropic scans each submission automatically for policy compliance, and some also go to a person for review. How long that human review takes depends on queue volume, but the portal stays open to new submissions regardless.